A zero data retention organization on the Claude API that has no Workspace of its own making will need to create one before turning on 30-day retention at the Workspace level. The per-Workspace setting in the Claude Console works only for non-default Workspaces. The reason is that retention is managed at the organization level for the default Workspace.